# Reply to a colleague: your proposed `ghcr.io` allow entry

Hi,

You asked whether to add this domain entry to our Claude Tag Bundle through the Claude Tag API (beta, Claude Enterprise only), so that the host is explicitly permitted:

```json
{
  "match": {"hosts": ["ghcr.io"]},
  "action": {"type": "allow"}
}
```

An allow entry lets matching requests through Agent Proxy, the proxy that enforces domain entries. It can also take away access that works today, so please consider four effects first.

**Methods shrink.** You left out `methods`, so the entry covers `GET`, `HEAD` and `OPTIONS`. Suppose a `POST` to this host succeeds now only because the environment's network access setting allows it. With your entry in place, that `POST` is refused unless a credential or a second allow entry matches it.

**Traffic gets decrypted.** Agent Proxy decrypts requests to an allow entry's hosts. Tools that use client certificates or certificate pinning break when that happens.

**A header can disappear.** `ghcr.io` is one of the Anthropic and GitHub hosts where Agent Proxy removes an `Authorization` header that Claude set on its own. A tool that depends on that header can fail.

**Credentials aren't guaranteed.** When both an allow entry and a Bundle credential match, the request usually carries the credential, even one from a Bundle attached more widely than the entry. Some channels behave differently. A channel with channel-only access can't use credentials from its workspace or any wider level, and its request can leave without one.

Check whether one of our Bundle credentials already matches these requests. If it does, skip the allow entry for them.